**Q: Once the asset-comps research files are written, what happens before the next phase begins?**

Consolidation, a coverage check and a checkpoint come first. The asset-comps skill in Anthropic's anthropics/life-sciences repository tells Claude to read the research files and consolidate them into `waypoints/findings.json`, whose schema is in `waypoint-schemas.md`, carrying every quote, source and anomaly across. Any PDFs that subagents listed are handled following the Download_Safety rules. Claude then checks coverage, and if Level 1 or Level 2 (marketed and late-stage competitors) is short of its target and the budget allows, it is to run targeted searches. The last step is a checkpoint with the user before proceeding to Phase 3, synthesis.